**Claude asked for `web_fetch` and my custom tool in one turn. What exactly goes in my next Claude API request?**

Run your client tools, the ones your code executes, and send a user message containing only `tool_result` blocks, one per client `tool_use` block in the response. `web_fetch` is a server tool, so it gets no result from you:

```json
{
  "role": "user",
  "content": [
    {
      "type": "tool_result",
      "tool_use_id": "toolu_01PjgRJLbXrXEMZwDNYLnBqk",
      "content": "Linux demo-host 6.8.0-52-generic x86_64 GNU/Linux"
    }
  ]
}
```

Leave the `tools` array unchanged. The fetch is still waiting to run, and a resume request that no longer defines it fails with a 400 whose message ends ``but no `web_fetch` tool was provided``.